A concert-listings site turns messy gig announcements into records with band, venue and date. Its trick was a dummy tool called `save_event` that never ran: the code compelled Claude to call it and read the arguments as JSON.

```json
"tool_choice": {"type": "tool", "name": "save_event"}
```

On Claude Opus 5.6 and Claude Sonnet 5.6 this request gets a 400, because those models reject forced tool use (`tool_choice` types `any` and `tool`). Claude Fable 5.1 and 5.2, Claude Mythos 5.1 and 5.2, Claude Opus 5.5 and Claude Sonnet 5.5 reject it too.

Since the site wanted JSON and never an action, the Claude API feature that fits is structured outputs, configured through `output_config.format`. The developer removes the dummy tool and the forced `tool_choice`, then requests the event record that way. Using `auto` with a prompt instruction and retries is the route for tools that really execute something.